**Q: We're evaluating the Prior Authorization Review skill for our plan. Where do the approve/pend/deny rules come from, and what will our reviewers see on screen?**

A: The rules come from rubric.md, the skill's decision policy file. The Intake & Assessment subskill (anthropics/healthcare) tells Claude to read rubric.md first to learn the current policy, follow the evaluation order it specifies, apply the APPROVE, PEND or DENY actions as the rubric defines them, and give a supporting rationale. The skill's README adds that in default mode the AI recommends only APPROVE or PEND, and that recommendations are drafts requiring human review.

The displayed summary shows each criterion's status (MET, NOT_MET or INSUFFICIENT) with a confidence percentage and its evidence, the count of required criteria met, the overall confidence, and the recommendation with its rationale.